**We're pausing a project for a quarter. My plan is to archive its agent memory store now and unarchive it when we resume. Any catch?**

The catch is that unarchive doesn't exist. For Claude Managed Agents memory stores, which are in beta, archiving is a one-way operation. The Python call is:

```python
client.beta.memory_stores.archive(store.id)
```

After it runs, the store becomes read-only and can no longer be attached to new sessions. When your project restarts, you couldn't attach that store to the new sessions or write to it again. If you expect agents to use the store next quarter, leave it unarchived. Archiving suits a store you've finished with but don't want to delete, such as an original that has been replaced by a consolidated one.